**Q: Hi all, we use Claude on Google Cloud, the Anthropic managed option, and I want to hook up our OpenTelemetry collector. What URL do I send the create request to?**

For Google Cloud (Anthropic managed), POST to this URL to create a telemetry destination, which registers your collector's OTLP/HTTP endpoint for the organization:

```
https://claude.googleapis.com/v1/projects/$ANTHROPIC_GOOGLE_CLOUD_PROJECT/locations/global/claudeOrganization/invoke/v1/organizations/telemetry_destinations
```

The host is `claude.googleapis.com`, not `api.anthropic.com`. Your project goes where `$ANTHROPIC_GOOGLE_CLOUD_PROJECT` appears, and the location segment is `global`. After `claudeOrganization/invoke` comes the same path that the Claude API uses, `/v1/organizations/telemetry_destinations`, which is why `v1` shows up twice in the URL. Send a JSON body with `endpoint_url` and `workspaces`, and authenticate with a Google access token.